A procurement specialist is comparing several AI vendors for her company's developers and wants to know what tipped the decision for an organization that had already done such a comparison.

At Palo Alto Networks, the team led by Gunjan Patel, Director of Engineering, evaluated multiple AI solutions and chose Claude on Google Cloud. One reason given in the company's Claude Platform case study is coding performance: in the evaluation, Claude consistently demonstrated superior performance in coding tasks while maintaining high accuracy and security standards. That finding comes from Palo Alto Networks' own evaluation. It was one of several reasons, alongside Patel's view of Anthropic's attention to safety and security and Google Cloud's flexible pricing units. The company went on to use Claude 3.5 Haiku for real-time code completion and Claude 3.5 Sonnet for complex tasks in code chat.